# How to get an owner's product photo into a Canva design

The social-content-engine skill in Anthropic's small-business plugin (in the anthropics/knowledge-work-plugins GitHub repository) fills Canva templates through autofill, a request that places supplied values into a template's fields. Its gotchas file, a list of common failure modes, gives Claude these steps.

1. **Upload the photo.** Send it with `POST /v1/asset-uploads`.
2. **Wait for the job.** Poll `GET /v1/asset-uploads/{job_id}` until `status == "success"`.
3. **Take the right identifier.** Extract `asset.id` from the response and pass that exact ID into the autofill image field. The mistake to avoid is skipping the wait and passing the `job_id` instead, which, according to the skill, makes the design render a placeholder landscape where the product photo should be.
4. **Check every field.** Confirm that each image field has a confirmed `asset.id` before calling `POST /autofills`.
5. **Generate the batch together.** Fire all designs in the current batch at once and poll all jobs concurrently. Working one design at a time makes the owner sit through N round trips rather than one.
6. **Export and look.** When all jobs are complete, export each design, verify it visually, and only then present it.
7. **Show it through a durable route.** Either let Cowork's native carousel render the tool result automatically, or embed the permanent URL produced by `POST /exports`. If neither works, the final fallback is a link to the design's permanent edit URL, `https://www.canva.com/d/{design_id}`. URLs on `design.canva.ai` are never to be re-embedded.